**I'm new to this and don't know what to type. What are some simple first requests for the Cloudinary plugin in Claude?**

The Cloudinary plugin's listing on claude.com suggests several you can try once your Cloudinary account is connected. To store a file, ask "Upload this image to my Cloudinary account". To get a delivery URL that alters an image, try "Generate a transformation URL that crops to 400x300 with face detection and auto quality". For feedback on an image, the listing offers "Analyze this product photo and suggest optimizations". Each is phrased as an ordinary request to Claude in natural language.